**Q: Where do I declare monitors for a Claude Code plugin? Mine never start when I run Claude Code with `-p`.**

The second part is expected: plugin monitors don't start when the `-p` flag is used.

As for where they go, the default location is `monitors/monitors.json` under the plugin root. To put them somewhere else, set `experimental.monitors` in `.claude-plugin/plugin.json`. It accepts either a path to a `.json` file that holds the monitors array or the array written inline. Because it sits under `experimental`, its manifest shape may still change.

```json
{
  "name": "deploy-tools",
  "experimental": {
    "monitors": "./config/monitors.json"
  }
}
```